**I figured I'd flip on risk detection in self-hosted Claude Managed Agents today just to look at the UI, since nothing runs until some later scheduled time. Safe assumption?**

No. The first risk detection check begins immediately when you finish turning the feature on by clicking **Turn on for all agents** in your server's console.

That check does two things you should expect. It sends the content of recent agent sessions to your inference provider, and the resulting calls are billed to you. If some agents shouldn't be part of that first check, uncheck them in the agent selection step before you click the button. While the check is in progress, the **Risk detection** page shows **Check running**.